**Switching models under heavy load: command or picker**

How you leave a heavily loaded model depends on where the Claude Code session runs. In the Claude Desktop app's Code tab or Cowork, the change is made in the app's model picker, and the prompt is `Opus is experiencing high load. Switch to Sonnet.` Elsewhere the prompt points to the `/model` command, for example `Opus is experiencing high load, please use /model to switch to Sonnet`. A session on a Fable model sees Fable named instead: `Fable is experiencing high load`.